**Several browser calls in one Claude response**

A response from `claude-opus-5-6` may ask for a click, some typed text, and a key press all at once instead of spreading them across three turns. With the browser use tool on the Claude API, this appears as consecutive `tool_use` blocks named `left_click`, `type`, and `key` inside one assistant message. The message stops with `stop_reason` set to `tool_use`, just as it does when only one browser call is present. Multiple calls grouped in a turn this way are called a batch action.